Priya runs customer operations at a lending company, and a colleague told her that the vendor behind their automated support agents can be connected to Claude. She wants to know where to find it and how to recognize the right listing. The vendor is Lorikeet, and it appears as a plugin in the Claude marketplace on claude.com, at https://claude.com/marketplace/plugins/lorikeet. The listing carries the tagline "A universal concierge for complex businesses", which is the line she should look for to confirm that she has the correct page. To connect it, she uses the "Add to Claude" link on that listing, which opens in a new tab. The same page lists the plugin's tools by name, so she can read them before she adds it.